**Telling Claude Desktop that the model holds more**

Kenji's consultancy uses a provider that serves a model with a 1M-token context window. Yet Claude Desktop sessions on the firm's LLM gateway assume only 200K tokens for it.

He needs to declare the larger window, and the method depends on how the app learns about models:

- **Models listed in `inferenceModels`:** set a larger context window for the model.
- **Models discovered from the gateway:** mark the model as supporting 1M tokens in the gateway's model list, and set `modelPrefer1mContext`.

Kenji repeats this for each affected model. Where he uses `supports1m` or marks the model, the gateway must also accept `context-1m-2025-08-07` in the `anthropic-beta` request header. He then confirms from a new session that requests above 200K input tokens succeed. A Claude apps gateway differs: its policy's `desktop` block doesn't accept `inferenceModels`.